**Q: I've been asking Claude Cowork questions about our Slack for a while now. Am I right that the next step in Anthropic's adoption model is setting up scheduled automations?**

No, scheduling comes later, at Level 3. In Anthropic's five-level maturity model for Claude Cowork, the rung above chat questions (Level 0) is Level 1, which is about building something. At Level 1, Claude reads your files and connects to your tools in order to create something new, for instance a deck, an email, a spreadsheet or a diagram. The sample prompt that Anthropic's guide "Deploying Claude across your organization" gives for this level is "Here's the deal folder. Draft an investment memo."